**Q: Since turning on dynamic workflows, my primary stream is full of thread status events and my main agent's state display flickers. Is something leaking?**

It's expected. In Claude Managed Agents (beta), a workflow run's thread cross-posts its lifecycle events to the primary thread, as any child thread does. That covers `session.thread_created` and the `session.thread_status_*` events. The message events are not cross-posted. Thread webhooks for the run's threads are sent too.

If your display treats every status event as the primary thread's, it will jump around. Check `session_thread_id` on each one to tell a run thread's status events from the primary thread's. To see a run thread's messages, read or stream that thread directly.